**Rolling out a Claude connector to a single team**

Giving a connector to the team that needs it, while keeping it restricted to the tools admins are comfortable with, is what Anthropic says connector permissions in custom roles make possible for organizations on Enterprise accounts. Those permissions let an admin choose each role's available connectors and usable tools. Anthropic makes the claim in a Claude changelog entry addressed to IT and admins, under the title "Control connector access with custom roles."